The deployment template for a Java travel-itinerary planner declares a Claude key setting for every stage and leaves it blank where a token is used. With the older library, that blank was treated as the real key, so the team wrote startup code to clear empty settings.

The Anthropic Java SDK v3 (API version `2026-10-21`) handles this case itself. When no credential is set on the client builder, `fromEnv()` searches the environment, and an empty key or token counts as unset. A blank `ANTHROPIC_API_KEY` is skipped, so a filled-in `ANTHROPIC_AUTH_TOKEN` is used next. In v2, `fromEnv()` took the empty value as the key or token.

Java system properties are part of the search: `anthropic.apiKey` and `anthropic.authToken` count as the environment. The empty-value rule applies to them just as it does to variables. On v3 the team can delete its cleanup code.